A DevOps engineer joins a media company and inherits a connection between claude.ai and a private editorial-calendar server. The tunnel's page in claude.ai has no **Connect tokens** section, and he can't tell whether something is broken.

He is looking at a research preview tunnel. An MCP tunnel links a private Model Context Protocol (MCP) server to claude.ai, and a tunnel from the claude.ai research preview can be spotted by any of three signs on its page: a **Beta** badge, **Beta token**, or a missing **Connect tokens** section.

Seeing **Tunnels** in **Organization settings** doesn't prove that the company can upgrade, because research preview organizations have that page already. Before upgrading, the company still has to request access to MCP tunnels in Claude Enterprise from its Anthropic account team, giving its organization ID.